Status 400 with type `invalid_request_error` can come from a single trailing block in a Claude API follow-up message. The API treats anything placed after the client `tool_result` blocks, text for example, as a signal that the assistant turn has ended. If Claude had directly called a server tool (one the API runs) whose execution was deferred until your results arrived, the turn now closes with that call unresolved, and the request fails.